An internal IT helpdesk tool uses several cooperating agents. One has paused because spending hit the limit, and another is waiting for a technician to approve a tool call. The dashboard shows the session as needing action rather than out of money, and the developer is unsure whether an approval would even be accepted.

In a Claude Managed Agents (beta) multiagent session, a pending ask outranks the session budget cap. When one thread waits on `requires_action` and another is paused at `budget_reached`, the session-level report is `requires_action`.

The waiting request still needs its answer, and the budget does not block it. Answering is a settle event, one that finishes work already in progress, such as `user.tool_confirmation`, `user.tool_result` or `user.custom_tool_result`. The settled result is recorded without triggering a new model request. Work paused by the budget resumes when the budget is changed or removed.